Standard is the default review level in Claude's Code Review, where a review level sets how thorough the review is. Anthropic's changelog presents Standard as "a balance of depth, speed, and cost". The two alternatives are Quick, a lighter pass that is the fastest and cheapest, and Deep, the most thorough pass, which takes the longest and costs the most.